Website Generator by B12, a plugin in the Claude marketplace that builds websites and web apps, asks for two inputs at the start. The first is a name for the user's project or business. The second is a description of what to build, and the plugin's listing gives goals and structure as examples of what that description can include.